# Troubleshooting: a Claude Code cloud scheduled task runs at the wrong time

These entries cover schedule triggers on cloud scheduled tasks (formerly routines), the saved Claude Code configurations that run in the cloud on a recurring cadence or once at a future time. The feature is in research preview on Pro, Max, Ultra, Team and Enterprise plans and may change.

**The 9:00 run began several minutes late.** Runs placed exactly on the hour can start late. Move the time a few minutes past the hour, for example to 9:07, to start close to schedule.

**A cron schedule fires hours away from the intended time.** Preset frequencies such as hourly, daily and weekly take a time in your local zone, but cron expressions follow a different rule. An expression of five fields alone is read in UTC:

```text
0 9 * * 1-5
```

This one runs at 9:00 AM UTC on weekdays. When the field begins with a `CRON_TZ=` prefix, either keep the prefix and write the hours in its zone, or delete it and write the hours in UTC.

**No preset matches the cadence you need.** Create the task first, then open its edit dialog, select **Custom** and enter a cron expression, such as `0 */2 * * *` for every two hours. From the CLI, run `/schedule update`.

**The cron expression was rejected.** Any expression that runs more often than once per hour is refused. Lengthen the interval to an hour or more.

**The task shows Completed and doesn't run again.** A one-off task switches itself off after its single run. To repeat it, open the edit dialog on the web, select **One-time** or **Once** (the label depends on your dialog), set a new date and time in your local time zone, and save.